**Refusal responses: the seven platforms where they are stable**

Refusal responses are 200 responses with `stop_reason: "refusal"`, returned when a safety classifier declines a request to Claude. They have stable status on seven platforms:

* Claude API
* Claude Platform on AWS
* Amazon Bedrock
* Amazon Bedrock (bedrock-runtime)
* Microsoft Foundry
* Claude Models on Google Cloud (Anthropic managed)
* Claude Models on Google Cloud (Google managed)

Amazon Bedrock is listed twice because bedrock-runtime has its own entry, and Google Cloud is listed twice because the Anthropic managed and Google managed versions are separate.